**Questions and answers: List Plugin Shares and `BetaPluginShare`**

*Which request lists a Plugin's shares?*
In the beta organization API of the Claude Platform, the operation is called List Plugin Shares. It uses the GET method on this path:

```
GET /v1/organizations/plugins/{plugin_id}/shares
```

*Which Plugins does it concern?*
It concerns member-owned Plugins. The endpoint lists the shares that such a Plugin's owner has given.

*In what order do the shares appear?*
The order follows the time of the grant, with the most recently granted share at the start of the list.

*What does a `BetaPluginShare` object stand for?*
It stands for a single share given by the owner of a member-owned Plugin. An owner who has given three shares of a Plugin has given three things that this object describes, one apiece.

*How can a developer tell who gave a share?*
The giver is the Plugin's `owner`. If a member owns a Plugin and has shared it, that member, recorded as the Plugin's `owner`, is the one who gave the share.

*Does a share have an identifier that code can store?*
It does not. A `BetaPluginShare` has no ID of its own, and the only identifier in the List Plugin Shares path is `plugin_id`, which names the Plugin.

*Can this API edit a share?*
It cannot, because shares are read-only in this API.